**Formatting code only after Claude Code edits a file**

To run Prettier once Claude has edited or written a file, and to skip it for shell commands, file reads and every other tool, attach a command hook to the `PostToolUse` event in your Claude Code settings and filter it by tool name. The two tools to name are `Edit` and `Write`, joined into the matcher `"Edit|Write"`. Replace the `...` placeholder with your own arguments.

```json
{"hooks": {"PostToolUse": [{"matcher": "Edit|Write", "hooks": [{"type": "command", "command": "prettier --write ..."}]}]}}
```

With this configuration, a `Bash` or `Read` call leaves the formatter idle.